# Design note: what goes into `requestState` on an MCP server

**Context.** With Multi Round-Trip Requests (MRTR) in the MCP 2026-07-28 specification, a server that needs more input returns an `InputRequiredResult`, and the client later retries the original request. The server need not remember anything in between. It writes the context it needs into the optional `requestState` field, the client echoes the field back, and whichever server instance handles the retry works from that request alone.

**Format.** The field is an opaque string that means something only to the server, so the encoding is the server's choice. Base64-encoded JSON, an encrypted JWT and serialized binary are all acceptable. Clients are forbidden to inspect, parse or modify the string, or to assume anything about it.

**Trust.** A rule binding clients does not stop a malicious one. Since the value travels through the client, a server MUST handle any incoming `requestState` as attacker-controlled input. When the state affects authorization, resource access or business logic, the server MUST protect its integrity, for example with HMAC or AEAD, and MUST reject state that fails verification. Skipping that protection is allowed only if the worst outcome of tampering is a failed request.

**Replay.** Servers SHOULD place three items inside the integrity-protected payload and check each one on receipt:

| Item | Reject the state when |
| - | - |
| Authenticated principal | a different principal presents it |
| Short expiry (TTL) | it arrives after the expiry lapses |
| Identifier for the originating request, such as the method name and a digest of its salient parameters | it accompanies a request that does not match |

**Known limit.** These checks bound the replay window and block reuse across users and across requests. They do not make the state single-use; a server needing that must enforce it server-side.